**A long system prompt and more thinking than expected**

After a system prompt grows large or complicated, Claude Sonnet 5 may think on more requests than a developer would like. A prompt addition can push it toward direct answers, for example:

```text
Thinking adds latency and should only be used when it will meaningfully improve answer quality, typically for problems that require multistep reasoning. When in doubt, respond directly.
```

This works because the triggering behavior of adaptive thinking, the model's default, is steerable. As with any prompt edit, its impact on performance needs measurement.